Sections 1–7 of the Claude Gateway walkthrough for Google Cloud define the scope matched by the Terraform example in `examples/gateway/gcp/terraform/` of anthropics/claude-code. That scope begins with APIs, continues to a service account and IAM, and then an Artifact Registry repo. Networking follows, as a VPC with Private Services Access, and after it a private-IP Cloud SQL instance on PostgreSQL 16. Secrets come next, and the sequence ends with Cloud Run using Direct VPC egress.